**Reading a Linear team's visibility, members and labels**

To check a Linear team's visibility, query `visibility` rather than `private`, because `private` is deprecated. Who belongs to the team comes from `members` and `memberships`, while labels that are scoped to the team come from `labels`. The other team settings are `id`, `key`, `name`, `description`, `icon`, `color`, `cyclesEnabled`, `defaultIssueState` and `triageEnabled`. All of these are fields of `team` in Linear's GraphQL API, per the linear-api skill in Anthropic's claude-tag-plugins repository.

```graphql
team { members { nodes } memberships { nodes } }
team { labels { nodes } }
```